**Ctrl+B backgrounding**

Ctrl+B became a unified backgrounding shortcut in Claude Code 2.1.0, released on January 7, 2026. It covered both bash commands and agents. After the change, pressing Ctrl+B moved all running foreground tasks to the background simultaneously, so a single press affected every foreground task of either kind that was running at that moment.